When a Claude API application pays for more thinking than it needs, one remedy is to have Claude reason on fewer occasions and keep that reasoning shorter. Lowering the effort level does both. Difficult tasks may come out worse as a result, so the right level is best found by testing several against the prompts that the application actually sends.